Users of an interior-design chat assistant often step away to measure a room. The developer wants the first answer after they return to arrive as quickly as the answers in mid-conversation.

The 1-hour setting of prompt caching on the Claude API suits this. Prompt caching stores the repeated start of a prompt, and a cache is "warm" while the entry still exists and can be read. The shorter 5-minute duration can expire during a longer break.

In Anthropic's triage measurement on Claude Sonnet 5 and Claude Opus 5, the turn after a pause kept its warm-cache latency on the 1-hour setting. That latency result was reported for those two models. The 1-hour duration has a higher write price than the 5-minute one, so the developer should count how often long gaps occur and weigh that price against the response time.